An esports analytics team prototyped a match-review agent on Claude Managed Agents through the Claude API, where the session asks a stronger model for guidance mid-turn. The agent's `multiagent` block holds this setting, with the model left as a placeholder:

```
"advisor": {"type": "enabled", "model": ...}
```

Now the team wants to move to Claude Models on Google Cloud (Anthropic managed).

This capability, the advisor tool, is listed there for the Messages API only, in beta. The Claude API and Claude Platform on AWS each list it, also in beta, for both the Messages API and Managed Agents. On Google Cloud the team should use the Messages API form: add a tool of type `advisor_20260301` with the advisor model to `tools` and send the beta header `advisor-tool-2026-03-01`. To keep the Managed Agents setting, they can stay on the Claude API or use Claude Platform on AWS.